# Decision guide: run Claude's tool calls concurrently or in sequence?

With the Messages API, Claude asks for several tools in one response by default when those tools don't depend on each other. Each request is a `tool_use` block. Your loop owes a result for every block, but your code chooses whether the calls execute at the same time or one after another.

| What the tool calls do | Suggested execution |
|---|---|
| They only read data and are independent of each other. | Running them at the same time is usually safe. |
| They change data. | Running them one after another might be better. |
| They must happen in a set order. | Running them one after another might be better. |

**When concurrency fits.** Looking up a project's status, a site's weather and a permit's state are three read-only lookups with no dependency among them. Each spends most of its time waiting on another system. In Python, one thread per call lets those waits overlap, so they no longer add up:

```python
with ThreadPoolExecutor() as pool:
    results = list(pool.map(run_tool, calls))
```

Here `calls` is the list of `tool_use` blocks from the response, and `run_tool` is your function that executes one call and returns its result.

**What is at stake.** Sequential execution makes the user sit through every call in turn. Claude Academy timed those three lookups in a job-site check recorded in September 2026 on Claude Sonnet 5 (`claude-sonnet-5`). Parallel tool calls finished in 10.8 seconds, compared with 19.9 seconds for one tool call at a time. Newer models may give different results.

**What stays the same.** Whichever row applies, handle every tool call in the response and send a result back for each.